# How to open a support request for Claude or the Claude Console

These steps start a conversation with Fin, Anthropic's AI support bot. They are the same whether the problem concerns Claude or the Claude API and Console; only the account you sign in to differs.

1. Log in to your Claude account, or to your Console account for API and Console issues.
2. Click your initials or name in the lower left corner and choose "Get help." In the Console, the support messenger opens in the lower right corner.
3. Search the help resources in the messenger, or click "Send us a message" to begin chatting with Fin.
4. Click "Accept," then pick your issue from the options shown.
5. Add details if Fin prompts you for them.

There is a second entry point. While logged in to either account type, click the icon in the lower right corner of any Help Center page to open the same messenger.

## After you send the message

If your account includes human support and the issue needs further investigation, Fin passes it to the Product Support team. Support is asynchronous: a specialist investigates and then answers in the conversation you already opened. How long this takes varies by plan and by how severe the issue is.

You do not have to wait with the window open. Each reply shows up in the messenger and is also emailed to the address on the Claude account you were signed in with when you started the conversation. Answering that email continues the same conversation.

Time spent chatting with Fin has no effect on your Claude usage or spend limits.